A nurse who plays Minecraft to unwind after night shifts has started a new world and needs a first home, but she has no design in mind and no sense of what to gather. This is the case that house-blueprints is described for. It is one of the two components of House Blueprints for Minecraft, a plugin in the Claude marketplace. Its description says to use it when someone wants to build something in Minecraft and needs an idea, a design, a blueprint, a layer-by-layer plan, a block or material list or a schematic for it, and a starter house is one of its examples. With the plugin added to Claude, she says she wants a starter house and gets a plan to build it from.